Storing a batch reply in a text column or a file calls for one string, but a succeeded Claude API Message Batch result in Ruby holds its reply as content blocks. The conversion keeps the blocks whose `type` is the Symbol `:text`, takes the text from each, and joins the pieces. Ruby's `filter_map` and `join` do this in a single line on `result.message.content`:

```ruby
result = entry.result
if result.type == :succeeded
  reply = result.message.content.filter_map { |block| block.text if block.type == :text }.join
end
```

Refused and cut-off replies also count as `:succeeded`, so check `result.message.stop_reason` as well.